Blocking an action or giving Claude extra context from an MCP server depends on the shape of what the server's tool sends back to Claude Code. The required shape is one text content item whose entire content is a JSON output object in the hook format. Authors of tools that are called by an MCP tool hook, the `mcp_tool` handler type, should build their results this way when the hook is meant to block or add context.